**So I shared my Cowork live artifact with a colleague, and one part that loads fine for me gives her an error. I thought she'd see the same data I do, since it's my artifact?**

A shared live artifact (one made in Claude Cowork before August 19, 2026) runs on the viewer's access, not the sharer's. When your colleague opens it, it connects to her connectors and her data sources rather than yours. If she doesn't have access to one of the underlying data sources, that part of the artifact shows an error instead of your data. Sharing the link doesn't lend her your access, so check whether she has access to the data source behind the part that fails.